Sofia leads cost allocation at a software company and wants a checklist of the labels that can appear on a Claude spend record, so that she can plan chargebacks by team, workspace or product.

Get Cost By Dimension (`GET /v1/organizations/analytics/cost`), a beta endpoint of the Claude API, puts a row's dimension values in its `group` object. The example response shows these keys: `actor`, `actor_type`, `agent_id`, `api_key_id`, `claude_project_id`, `claude_tag_category`, `claude_tag_user_id`, `context_window`, `cost_type`, `deployment_id`, `environment_id`, `inference_geo`, `model`, `organization_id`, `product`, `rbac_group_id`, `service_tier`, `session_id`, `slack_channel_id`, `speed`, `tags`, `token_type`, `user_profile_id` and `workspace_id`.

Keys such as `model`, `product` and `workspace_id` are null unless that dimension is requested in `group_by[]`, for example `group_by[]=workspace_id`. For team chargebacks through `rbac_group_id`, a user in several groups counts fully in each group's row, so those rows overlap and can sum to more than the organization total.